**Q: Where does the job of claude-for-legal's policy-drafting skill end? And what happens if we start hiring in a new state?**

The `policy-drafting` skill in Anthropic's employment-legal plugin names three things it does not do. It does not approve the policy; it drafts, and a human approves. It does not roll the policy out, since communicating to employees is an HR workflow. It also covers only the jurisdictions in the company's footprint, the states and countries where it has employees, so it should be re-run if that footprint expands.

Once the policy is approved, the handoff goes to the handbook-updates skill, which diffs the policy against the current handbook and flags what changes.